**Decision guide: fitting a new kind of agent to openshell-policy**

The openshell-policy reference in anthropics/claude-quickstarts gives each kind of Claude Managed Agents agent a profile and a signed ceiling, which caps the network access of its NVIDIA OpenShell sandboxes. Four questions show whether an agent fits the design as it stands.

**Does the agent use MCP servers, web search or web fetch?** That traffic never enters the sandbox. Managed Agents connects to MCP servers on its own, the two web tools run on Anthropic's side, and no MCP allowlist exists for a self-hosted environment. If the profile does not set `outside_routes`, `admit` refuses the session. The check happens at the arrival of a work item, so a later update to the session goes unnoticed until the following work item.

**Will sub-agents need a different level of trust from their parent?** If so, put them in separate sessions with separate profiles. Sub-agents within one session have the same sandbox, the same token and the same policy.

**Will it need more filesystem access as it works?** Settle that in advance. OpenShell fixes filesystem, Landlock and process rules at sandbox start. The design never grows them, and `base.yaml` is the only place they come from.

**Does it need a secret to call a service?** The reference has not wired up OpenShell's egress credential injection. It lacks both a dispatcher step that attaches a provider per sandbox from your secret store and ceilings that say which credentials may bind to which hosts. Do not place secrets in the sandbox's environment or files. Treat any rule with `credential_binding` as unproved, because it has yet to be checked whether `openshell-prover` models that field.